**Reading a file outside the listed folders**

In a local Code session, Claude may open a file with the Read tool from a location that the administrator never listed. This is allowed when the file is a long tool result saved by that same session. Claude Desktop v6.6395.0, released 2026-11-17, made this exception for third-party deployments in its handling of `allowedWorkspaceFolders`.